**Q: We want Terraform-style automation to own every domain entry in our Claude Tag Bundles. Are any entries off-limits to the API?**

Yes. The Claude Tag API, a beta available only to Claude Enterprise organizations, treats some domain entries (a Bundle's allow and block rules for requests) as read-only. You can spot them by `read_only: true` in the response. The API can read such an entry, so your automation can still report on it. Writing is refused in both forms: `POST /domains/{domain_id}` to update it and `DELETE /domains/{domain_id}` to remove it each return `400` with the error code `domain_read_only`. Have the automation check `read_only` first and leave those entries out of its update and delete plans.